**Streaming and resuming requests in Message Batches**

Streaming isn't supported by the Claude Message Batches API, and a resuming request gets no exception. When a request that enabled Resumable Messages (beta header `resumption-2026-10-08`) pauses in a batch, its resumption token goes back in a new batch so that Claude can continue the turn. That follow-up request must not be streamed. Its result is read after the new batch ends.